**Testing session creation with cURL and a federated token**

*We use federated identity for our workloads. I'd like to fire one cURL request that creates a Managed Agents session. How do I get a token, and is there a catch?*

Configure Workload Identity Federation with the default `workspace:developer` scope. Your workload then exchanges its identity token for an access token, and you supply that access token to the cURL request in the `ANTHROPIC_AUTH_TOKEN` environment variable.

The catch is precedence: `ANTHROPIC_AUTH_TOKEN` overrides your federation settings. Set it only in the shell where the cURL request runs, so that it doesn't displace federation elsewhere. Claude Managed Agents is in beta, with the beta header `managed-agents-2026-04-01`. The Claude API accepts other credentials too, such as an API key.